**Planning to retain an EFS bucket that no workspace uses**

Some organizations need to plan on retaining their Amazon S3 bucket, with Anthropic still able to reach it, even when every workspace has let go of it. For them, the storage destination can't be deleted once a workspace has used it, so the **Draining** label under **Storage destinations** persists. This condition applies to customer-owned storage for the Enterprise Frontier Safeguards (EFS) beta on Claude Platform on AWS.